Three dollars per user per month ($3/user/month) became the price of a standard Claude Team seat for verified nonprofits in low- and middle-income countries. That figure results from a reduction of roughly 90%. The United Nations General Assembly in September 2026 was the occasion on which Anthropic launched this new nonprofit discount.